An overnight refactoring agent for a hotel's housekeeping scheduler sometimes breaks working code late in a long run. The developer's workaround is to copy the project folder by hand each evening and hope that one snapshot is enough.

With the Claude bash tool, where Claude requests commands and the application runs them in a persistent session, saving progress can be part of the run itself. Git operations and backups are both common patterns for the tool:

```bash
git status && git add . && git commit -m "message"
tar -czf backup.tar.gz ./data
```

In long-running agent workflows, Git can serve as a checkpoint-and-recovery mechanism: each commit marks a state the agent can return to when a later step goes wrong. The `tar` command archives the data folder. Any files these commands create are still there for the next command in the session.